**Q: Each of our customers gets their own subdomain for our MCP server. How do I stop Claude from accepting any random address, and does capitalization matter?**

Choose **URL pattern** in the **Connection** step of the Claude connector submission portal and supply an anchored regular expression that every customer's URL has to match. For example:

```
^https://[a-z0-9-]+\.mcp\.example\.com/mcp$
```

Users enter their own URL when they connect, and Claude accepts it only when it matches your expression.

Capitalization matters in the host part. Claude converts the host of the entered URL to lowercase before it checks the match, so write the host portion of your pattern in lowercase as well. Also note that a listing with a URL pattern can be published only after it has the **Verified** label.